Lockout insurance in Claude Enterprise means giving the Owner role to at least two members, and doing so before single sign-on is configured. It keeps a misconfigured group sync from locking the admin team out of the settings that would fix the problem. In an organization that does not use identity provider (IdP) role mappings, these Owners should be assigned directly by name, not through a group. Organizations with IdP role mappings instead place them in the group mapped to Owner before saving the mapping.